**Our prototype agent lives in the Claude Console. What's the clean way to move it into git?** *We want changes to go through pull requests from now on, without ending up with a copy.*

Download the agent from the Console with **Export as code**. The download includes its own `claude-lock.json`, the lockfile that `ant apply` uses to map each file to a resource ID. Because that mapping comes with the download, running `ant apply` on it updates the resources you built in the Console instead of creating them again.

Keep the lockfile and commit it with the files. Writing the agent file by hand doesn't give the same result: `ant apply` manages only resources in the lockfile, so a hand-written description of an existing agent produces a second agent. The command needs `ant` CLI version 1.30.0 or later.